# A Conversation About Picking the Next Cap for a Managed Agents Session

Two engineers are looking at a Claude Managed Agents session that runs a dynamic workflow. Its budget, a cap on list cost, was "2000", which is $20 because budget amounts are in cents. The session is idle with `stop_reason: budget_reached`.

**Ravi:** I want to give it a bit more room. What number do I have to beat?

**Lena:** The list cost consumed so far. Look at the event directly before `session.status_idle`. In a budget pause that is always `session.usage`, a snapshot of cumulative usage and tracked list cost, and both come after the `session.thread_status_idle` events from the threads. Ours shows $20.37, because the last request crossed the cap.

**Ravi:** So $20.25 would do, since it's above the old cap?

**Lena:** No. The old cap plays no part in the rule. A new value may be higher or lower than the previous one, and the condition is that it sits above consumed list cost. $20.25 is below $20.37, so it doesn't qualify. "2500" does.

**Ravi:** After the update, which event do I send to restart it?

**Lena:** None, and no event would work. An accepted budget update resumes the paused work automatically. Removing the cap with `"budget": null` resumes it too.

**Ravi:** How do I confirm that the workflow is moving again?

**Lena:** Watch the run's events. It emitted `workflow_run.status_idle` when the budget paused it, and it will emit `workflow_run.status_running` on resuming. Each run that the budget paused gets that pair.